At a fleet-tracking company, a Go service and a Java service both need Claude to turn GPS logs into driver reports by way of Google Cloud. Each developer added the main Anthropic library and cannot tell whether that is enough.

For Claude Models on Google Cloud (Google managed), both languages take two installs: the core SDK and a Vertex piece. In Go, which authenticates through `vertex.WithGoogleAuth()`, the commands are:

```bash
go get github.com/anthropics/anthropic-sdk-go/v2
go get github.com/anthropics/anthropic-sdk-go/v2/vertex
```

Java, which uses `VertexBackend`, needs two artifacts at version 3.27.0. With Gradle they are declared like this:

```kotlin
implementation("com.anthropic:anthropic-java:3.27.0")
implementation("com.anthropic:anthropic-java-vertex:3.27.0")
```

A Maven build declares the same pair as dependencies, with group ID `com.anthropic`, artifact IDs `anthropic-java` and `anthropic-java-vertex`, and version `3.27.0`.